**Case study: a bookshelf with no 3D printer**

Marco owns a saw and a drill, has no 3D printer, and wants a shelf under his window. Claude 3D Builds, an artifact type for designing physical objects that is in beta on Pro, Max, and Ultra plans, still fits his project. Claude can help build a design with other materials, including printable templates. He writes:

> "Use 3D Builds to design a low bookshelf that fits under my window, 48 inches wide and 28 inches tall. I have a saw and a drill. Include a shopping list and assembly steps."

His working view is Build it, which every design has. It shows the parts needed and can include files for making them. If assembly steps had been absent, a request in the chat would be the way to get them.

Marco then adjusts the model. He sets an exact shelf size by opening Parts, choosing the part, and typing a value. To point out a corner he dislikes, he clicks "Change," clicks the spot, and describes the fix. He also draws one shape himself with "Edit by hand." Because hand edits may put the Build it steps out of date, he clicks "Update" so that Claude updates them.

Before cutting, he asks in the chat for a stress test, an estimate of whether a part might bend or break under a load. He reads the result narrowly. It covers one part at a time and ignores joints, tipping, and sudden impacts. For printed parts, it also may not fully account for infill, meaning how solid the print is inside. A passing design can still fail, so he has a qualified person review the shelf, since it could hurt someone if it failed.